**Matching an identity provider quirk to its gateway setting**

Suppose your identity provider supports the authorization-code flow but rejects Proof Key for Code Exchange (PKCE). A Claude apps gateway handles that once you set `oidc.use_pkce: false`. A different case is private public key infrastructure (PKI), which calls for `oidc.ca_cert_pem`. The third case is an OpenID Connect issuer on loopback, and the gateway needs `CLAUDE_GATEWAY_ALLOW_LOOPBACK=1` for it. All three concern how the gateway that Claude Code developers sign in to connects with the identity provider.